**Reports(Legacy Reports) tag and its agent reports**

"Reports(Legacy Reports)" is a tag of the Zoom Contact Center API with 7 operations, all of them GET. Three of the seven are agent reports under `/contact_center/analytics/agents/`. The partner-built Zoom plugin in anthropics/knowledge-work-plugins lists them as agent leg reports, agent's status history reports and agent's time sheet reports:

```
GET /contact_center/analytics/agents/leg_metrics      listAgentLegMetric
GET /contact_center/analytics/agents/status_history   listAgentStatusHistory
GET /contact_center/analytics/agents/time_sheets      listAgentTimeSheet
```